**Artifact content left out of a Claude data export**

A Claude data export lists artifacts as links and does not include their text, files, saved data, comments, or earlier versions. Files uploaded to artifacts are excluded as well. Saved data is in transition: Anthropic is removing artifacts' saved data from exports, so a user's export may still include it until that change reaches them.